One command string can hold a multi-step job. A pipe feeds the process list into a filter in `ps aux | grep python`, and feeds Python file names into a search in `find . -name "*.py" | xargs grep "pattern"`. The `&&` operator links installing and building in `npm install && npm run build`, and testing and coverage reporting in `pytest && coverage report`. These are common patterns for the bash tool in the Claude API, where Claude requests each line and the application executes it.